Use `make` targets, not `agentcore launch/push/build`: the README of the Long-Horizon Coding Agent Demo notes that those subcommands are broken, even though the `agentcore` CLI itself, installed with `pip install bedrock-agentcore`, is still required. To run this archived demo from anthropics/riv2025-long-horizon-coding-agent-demo you also need local Docker, a configured AWS CLI and CDK, GitHub Actions enabled on a repository, and Bedrock AgentCore access on your AWS account.